Aiko wrote her own adapter so that her company's agent keeps its sessions in the database the team already runs. She has been checking it with a handful of home-made tests and isn't sure they cover what the SDK expects from such an adapter.

The Claude Agent SDK for TypeScript added a tool for this in release 0.3.345: the entry point `@anthropic-ai/claude-agent-sdk/testing`. It exports `runSessionStoreConformance`, which tests a `SessionStore` adapter, the kind of storage adapter Aiko wrote. It works in any test runner, so she keeps the one her project uses.

```ts
import { runSessionStoreConformance } from '@anthropic-ai/claude-agent-sdk/testing';
```

The entry point was released as alpha, which Aiko should bear in mind when she adds it to her test suite.